Linking a cron firing to the session it produced is possible in Claude Managed Agents (beta) because every attempt to trigger a deployment is recorded. Scheduled and manual attempts are treated alike. When a session was created, the record holds its `session_id`; otherwise the record holds an `error.type`, for example `session_rate_limited_error`. The record is called a `deployment_run`, and it is recognizable by the `drun_` prefix on its ID.